**Our identity team registered an OAuth client for the agents and asked which secret we plan to rotate. We run self-hosted Claude Managed Agents with workload authorization grants. What do I tell them?**

Tell them this client has no client secret. The server authenticates as the OAuth client with the agent identity signing key, the key that signs agent tokens.

What you need from the registration is the client ID. Put it in the `client_id` field of the matching entry in `agent_identity.wag.authorization_servers`, the file-only list of OAuth authorization servers that your server asks for agent access tokens. The field is optional and has no default: fill it in only when the authorization server requires a registered client.